**A countdown that jumps back to full after summarizing**

An agent built on the Claude API works through a long refactor, and its harness condenses the early messages into a short summary. On the next request the token countdown starts over at the full allowance. The cause is that the server keeps no record of what was spent before the client edited the history. Passing `remaining` in the `task_budget` object makes the countdown continue rather than return to `total`. This applies to task budgets, a beta feature (`task-budgets-2026-03-13`) whose countdown is visible only to the model, so the response `usage` object will not show the reset.